**Q: Our team has its own jargon and a specific way we want reports done. I've used Claude Cowork for a while, but how do I get it to follow our process rather than a generic one?**

Use skills and plugins. In Claude Cowork, you can build skills for your recurring processes, such as the report routine you described. Plugins give you three options: install one, customize one, or bundle your skills into one. The purpose of both is that Claude knows your vocabulary, your steps, and the outputs you expect. Before you rely on a new skill, validate it with evals, which are evaluations of how the skill performs.